**Is Claude Dashboards still around? I went looking for it and keep seeing something called Claude Data instead.**

They are the same product. Anthropic's Claude changelog announced that Claude Dashboards had become generally available and had taken a new name, Claude Data. The stated reason for the rename is that the product covers more than dashboards. One example of that wider scope is that Claude can help draft data stories or narrated videos from a user's metrics. Anyone who knew the product as Claude Dashboards should now look for it under the name Claude Data.